Breaking down a rival's pitch takes four questions in the `/competitive-brief` skill: what outcome the customer is promised, what proof supports it (data, testimonials, demos), how the product delivers that outcome, and what the rival says no one else can do. The answers are recorded for every competitor under the labels Promise, Evidence, Mechanism and Uniqueness. The marketing plugin in Anthropic's knowledge-work-plugins repository names this framework the Value Proposition Comparison.